**Q: Where do I change the OAuth scope that Claude Tag requests for my federated Google Cloud identity? I can't find the field.**

No such setting exists. When Claude Tag's federated agent access exchanges its identity token for a Google Cloud credential, it always requests this scope:

```
https://www.googleapis.com/auth/cloud-platform
```

Google Cloud APIs accept that scope, so IAM is what decides what the credential can do on them. To give Claude more access on an API such as Cloud Storage, grant the IAM permission to the service account, or to the federated identity when no service account is named. APIs that need an OAuth scope of their own, such as the Google Drive, Calendar, and Gmail APIs, answer 403 for insufficient scopes whatever IAM allows.